**We already have a data-governance policy, and someone on our security team reviews logs regularly. What's the standard visibility setup for Claude Enterprise in our situation?**

You match the default case, which assumes two things: a data-governance policy covering this class of content, and a security or compliance review process that a named reviewer already runs. Set the retention window, which controls how long conversation content is kept, to whatever that policy already specifies. Then have the Primary Owner turn on the Compliance API, the record carrying activity events, chat data and file content, and route it into the review you run today. The Compliance API is generally available for Claude chat on Enterprise plans, excluding Public Sector organizations.